**The `coinbase-mcp` skill**

`coinbase-mcp` is a skill included in the Coinbase plugin in the Claude marketplace on claude.com. It does three things. First, it connects hosted Coinbase MCP (Model Context Protocol) through native OAuth, an authorization protocol. Second, it verifies access. Third, it uses the tools exposed by the selected client for market data, portfolios, orders and other supported workflows.